Workspace User and Workspace Developer are two of the roles that a member can hold in a Claude Platform workspace. Workspace User permits use of the playground and nothing else. Workspace Developer permits creating and managing API keys and using the API. Since roles are set separately in each workspace, a member's role in one can differ from their role in another, which allows fine-grained access control.